**List Plugin Installation Settings**

List Plugin Installation Settings belongs to the Claude platform's beta organization Plugins API and returns the installation settings of an organization-owned Plugin:

```
GET /v1/organizations/plugins/{plugin_id}/installation_settings
```

An installation setting says which members the Plugin is for. The endpoint orders its results by creation, with the most recently created setting first.